**Q: Once I've pointed Terraform at one of my Bedrock agent memory stores, what can I actually read back from it?**

The Anthropic Terraform provider's `anthropic_beta_bedrock_memory_store` data source, which retrieves a named container for agent memories on Amazon Bedrock, exposes ten read-only attributes: `archived_at`, `backend`, `created_at`, `created_by`, `description`, `id`, `metadata`, `name`, `resource_arn` and `updated_at`.

Most of them are Strings. The exceptions are `metadata`, which is a Map of String, and `backend` and `created_by`, which hold nested attributes. The two arguments that you set yourself are separate from this list: the required `memory_store_id` and the optional `betas`. The provider is in public beta, so breaking changes may occur.